Token caching is the sixth best practice listed in the authorization-patterns reference of the partner-built Zoom plugin in Anthropic's knowledge-work-plugins GitHub repository. It means caching token info so that an application avoids repeated validation calls. Token info is the data about an OAuth access token, including its scopes, that a Zoom integration's backend reads when deciding whether an operation is allowed. The caching takes place in the developer's own application.